**Resetting a demo project between workshops**

Marta teaches a weekly coding workshop and demonstrates Claude Code in the same sample folder each time. She wants every session to start clean, so she has been hunting down old conversations and leftover tasks by hand.

A single command covers this. Claude Code 2.1.126 (May 1, 2026) added `claude project purge [path]`, which deletes all Claude Code state for a project: its transcripts, tasks, file history and config entry. The command supports the flags `--dry-run`, `-y/--yes`, `-i/--interactive` and `--all`.

Because transcripts and file history are among the things deleted, Marta does a dry run before the real purge:

```bash
claude project purge ./workshop-demo --dry-run
claude project purge ./workshop-demo
```

She can confirm that her installation is 2.1.126 or later with `claude --version`.